**Q: How much ground does the Modern Web Guidance plugin cover? Is it CSS only?**

It goes well beyond CSS. Modern Web Guidance, a plugin in the Claude marketplace that gives coding agents current web platform expertise, covers 102 modern web features in three areas: CSS & Layout, HTML & DOM, and JavaScript & APIs. Alongside those features it includes 129 real-world developer use cases, which span accessibility, forms, performance, and UI components. The two counts measure different things: 102 is the number of web features, while 129 is the number of developer use cases.